**Building a tool in Claude and sharing it**

A person who wants to build a tool in Claude and then share it can do so with custom artifacts. Learning material for this exists on Claude Academy in the form of a 9-minute tutorial. Both the purpose and the feature name appear in its title: "Build and share tools in Claude with custom artifacts."